File and shell tools on, both web tools off, every call judged by the server: this is the recommended setup for prebuilt tools in Claude Managed Agents, with a web tool turned on only when the job needs it. It leaves `bash`, `read`, `write`, `edit`, `glob` and `grep` available. Add the following `agent_toolset_20260401` object to the agent's `tools` array to get it.

```json
{
  "type": "agent_toolset_20260401",
  "default_config": { "enabled": true, "permission_policy": { "type": "auto" } },
  "configs": [
    { "name": "web_fetch", "enabled": false },
    { "name": "web_search", "enabled": false }
  ]
}
```